Printing a string as raw text instead of JSON became possible in Anthropic's `ant` CLI (anthropics/anthropic-cli) on 2026-04-23. The release of that date, version 1.3.0, introduced an option for raw (non-JSON) strings. A user can type the short flag `-r` or spell out its full name:

```
--raw-output
```